Aisha sells training workshops and tracks them in Salesforce. A client's finance manager has started turning up in meetings about one deal, yet he isn't linked to it, and Aisha isn't sure he exists in the system at all.

The deal cleanup checklist in `crm-autopilot`, part of Anthropic's small-business plugin, handles this in a set order on Salesforce. Claude reads the people linked to the deal through the `OpportunityContactRoles` subquery. A missing person is created as a `Contact` before any role is proposed. If he is already there as an unconverted `Lead`, Claude reports that existing record instead. The link to the deal is an `OpportunityContactRole`, which comes after the `Contact`. Both the `Contact` and the role are announced before writing, so Aisha sees each one first, and only what she approves is written.